**Q: I've written plenty of JSON-style schemas. Can I put nested objects or a list of records in an MCP elicitation form?**

No, elicitation schemas are deliberately limited. These schemas describe the form that an MCP server asks the client to show during a tool call, and the `build-mcp-server` skill in Anthropic's `mcp-server-dev` plugin lists their rules. Objects must be flat, with no nesting and no arrays of objects. Properties must be primitives: `string`, `number`, `integer`, `boolean` or `enum`. String formats are limited to `email`, `uri`, `date` and `date-time`. Set `title` and `description` on each property, because they become the form labels. Data that doesn't fit these constraints is the skill's signal to escalate to a widget.